The span category of event types in Claude Managed Agents (beta) has five members, and none of them carries the agent's work itself. They are observability markers placed around activity so that timing and usage can be tracked. `span.model_request_start` and `span.model_request_end` make up the pair for model inference calls. The remaining three, `span.outcome_evaluation_start`, `span.outcome_evaluation_ongoing` and `span.outcome_evaluation_end`, belong to the evaluation of an outcome, which is something defined for the agent to work toward.